**Should `mongodb-query-optimizer` be used on every query I write with the MongoDB Atlas (Managed MCP) plugin?**

No. The skill helps with MongoDB query optimization and indexing, but its description in the MongoDB Atlas (Managed MCP) plugin limits it: use it only when the user asks for optimization or performance. The description gives sample requests that qualify, including "How do I optimize this query?", "How do I index this?", and "Why is this query slow?" A request simply to generate a read-only query from natural language belongs to another skill in the plugin, `mongodb-natural-language-querying`. Bring in `mongodb-query-optimizer` when speed or indexing is what you are asking about.